**Incident review: an agent saved half a file**

*What happened.* A coding agent built on Claude Opus 5.6 streamed its responses and exposed a `write_file` tool with `strict: true`, the Claude API setting that holds tool inputs to their schema. One response ended with `stop_reason: "schema_enforcement_failed"`. The agent's loop ignored the stop reason, took the stream helper's final message and executed the last `tool_use` block, whose input was incomplete.

*Why it was wrong.* On Claude Opus 5.6 and Claude Sonnet 5.6, a response with that stop reason is to be discarded. It can have empty `content` or truncated JSON, and its tool calls must never run. Execution belongs only after `stop_reason: "tool_use"`, and on a stream only once `message_stop` has arrived. Even a successful response can contain fewer calls than Claude made.

*Other routes to the same fault.* The team listed the ways an SDK tool runner (beta) could have done this too:

- Older tool runners can run the incomplete call, so the SDK needs updating.
- Current releases still run it through `generate_tool_call_response()` / `generateToolResponse()`, or when the turn is added with `pushMessages()` or `setMessagesParams()`.
- With `run_tools_eagerly` / `runToolsEagerly`, a complete call can run before the stop reason is known.

*Changes made.* The loop now checks the stop reason before dispatching anything. The team also revised two limits that had little margin. Output that isn't returned can count toward `max_tokens`, so the limit became about twice the expected output. The idle timeout on the stream was lengthened, because structured outputs arrive in larger pieces and pings can be 30 seconds apart during a long pause.